`--genome`, `--read_length` and `--narrow_peak` are three common parameters in the bio-research plugin's reference for nf-core/atacseq 2.1.2 (anthropics/knowledge-work-plugins). `--genome` has no default, and the values listed for it are `GRCh38`, `GRCh37` and `mm10`. `--read_length` gives the read length used for optimizing MACS2, the tool that makes the pipeline's peak calls, and defaults to 50. `--narrow_peak` defaults to true, which yields narrow peaks; setting it to false gives broad peaks.